**`model` in a `turn.step` event (Claude Code mods)**

Changing `model` on the event passed to `next` sends that request to a different model. A Claude Code mod does this in a `turn.step` hook, the JavaScript async generator that runs before each model request. Before Claude Code v2.1.309, an alias such as `haiku` went out as written. If the request fails with a model error, update to v2.1.309 or later, or use a full model id.

```javascript
on('turn.step', async function* ($, e, next) {
  return yield* next({ ...e, model: 'haiku' })
})
```